**Reviewing a colleague's `cma-server-values.yaml` for self-hosted Claude Managed Agents. It has `image`, `database` and `environments`, and a trial install passed. Anything a passing install wouldn't catch?**

Look for a top-level `release` line. The server chart installs on Kubernetes without it, so a successful trial tells you nothing about whether it's there. The trouble comes afterward: without `release`, the chart refuses any later `helm upgrade`, even one that only changes a setting.

The value is the release's version, the same one used as the image `TAG` when the images were built:

```yaml
release: 1.2.3
```

Replace `1.2.3` with your version. Copy the same line into the sandboxes chart's values file, `cma-values.yaml`, since that chart also refuses `helm upgrade` without it.